**Walkthrough: How Bluenote's Agents Keep Regulatory Documents Traceable**

Bluenote builds AI agents with Claude for life sciences organizations. Consider a scientist who needs a study report during drug or device development. The capabilities below, described in Anthropic's Bluenote case study, each bear on that job. They are grouped here by purpose, and the order is illustrative.

**Getting the data.** Bluenote integrates with a client's existing systems and data warehouses, so established practices stay in place and regulatory standards are not compromised. Its agents securely retrieve data from those warehouses and from quality management systems for end-to-end data traceability and consistency.

**Reading the background.** Document processing agents scan hundreds of pages to find critical data points, research findings and regulatory requirements. They extract key information from scientific documents in minutes instead of hours.

**Writing the report.** Technical documentation agents create regulatory documents with proper citations. Study reports are among their outputs, along with validation documentation and compliance forms. Claude's citation capabilities are crucial here. Bluenote CTO and Founder Katsuya Noguchi said, "For medical and technical documentation, tracing content back to source data at a granular level is critical for quality control and audits." He added that Claude lets Bluenote deliver high-quality, reliable outputs traceable to sources.

**Checking existing documentation.** Using the latest regulatory guidelines, Bluenote's agents identify gaps in documents the client already has and propose opportunities for increased compliance and quality.

CEO and Founder Fatima Sabar described the person this work is meant to relieve: "No PhD scientist with 20 years of experience wants to spend half their time on FDA paperwork."